**Default retry count in the Anthropic Java SDK**

Automatic retry is built into the Anthropic Java SDK, the library for calling the Claude API from Java. When a request fails with one of the errors the SDK treats as retryable, such as a 429 Too Many Requests response, the SDK sends it again up to two times by default. Counting the original call, a request gets three attempts in all. The `maxRetries` method on the client builder changes this number.